Searching a newly acquired veterinary scheduling codebase for model names, an engineer finds three: `claude-2.0` in appointment reminders, `claude-2.1` in visit summaries, and `claude-3-sonnet-20240229` in the website chat. She needs to know whether any can be switched back on as written.

None can. Anthropic deprecated Claude 2, Claude 2.1 and Claude Sonnet 3 on January 21, 2025 and retired all three on July 21, 2025. Requests to retired models fail; on the Claude API, the Messages API returns a 404 `not_found_error`.

The recommended replacements differ by model:

| Retired model | Recommended replacement |
| --- | --- |
| `claude-2.0` | `claude-opus-4-8` |
| `claude-2.1` | `claude-opus-4-8` |
| `claude-3-sonnet-20240229` | `claude-sonnet-5-5` |

Reminders and summaries move to `claude-opus-4-8`, the chat moves to `claude-sonnet-5-5`, and she tests each feature before release.